# Troubleshooting: Work That Moved or Stopped Starting in Claude Code 2.1.218

Claude Code 2.1.218 (July 22, 2026) changed where and when several commands and skills ran. The entries below match each symptom to its cause.

**Symptom: `/code-review` no longer fills the conversation with review work.**
This was intended. The release changed `/code-review` to run as a background subagent, a separate agent that works outside the main conversation, so the review activity stayed out of your conversation. The command also kept stacked slash commands as its review target. No fix is needed.

**Symptom: Claude stopped launching deep research during a task.**
Version 2.1.218 made `/deep-research` a manual command. Claude ceased to start it on its own, so it began only when a person invoked it. Type the command yourself when you want it:

```text
/deep-research
```

**Symptom: a forked skill now runs in the background.**
Skills whose frontmatter (the metadata block at the top of the skill file) contained `context: fork` switched to background execution by default in this version. To restore the earlier behavior, opt out in the skill concerned by adding `background: false`:

```yaml
---
context: fork
background: false
---
```

The opt-out applied per skill, so each forked skill that should stay out of the background needs its own `background: false` line.

**Confirming the version.** Run `claude --version` to see which release is installed and compare it with 2.1.218.